**Q: Our Claude Code cloud sessions run on our own runners. So when Claude uses the Slack connector, that call comes from inside our network, right?**

No. In Claude Code self-hosted environments (public beta on Team and Enterprise plans), a runner is the process you deploy inside your network to execute cloud sessions, but the runner doesn't call connector tools. Connector tools are the claude.ai connectors, such as GitHub, Slack, and Linear, and Anthropic calls them from its own infrastructure. When Claude uses the Slack connector in a self-hosted session, the traffic passes through `api.anthropic.com` and does not originate inside your network boundary. The same holds for the GitHub and Linear connectors.